**Q: Can Claude keep an eye on CI for a pull request I wrote myself, or only for ones it created?**

Either kind works. Once a pull request exists, Claude Tag can watch it regardless of whether Claude or a person opened it. Claude subscribes to that pull request and posts in Slack when the CI status changes, so you can stop reloading the page to see whether the checks have finished. Give it the PR number and the repository in your message, for example:

```text
@Claude watch PR #482 in acme/data-pipeline. When CI finishes, post the result here, and tag me if anything failed.
```